When a successful Bash or PowerShell command prints a lot of text in Claude Code, Claude may not get all of it inline. Past a character limit, Claude Code writes the output to a file, and what reaches Claude is a brief preview plus the path to that file. From Claude Code v2.1.261 onward, you can choose that limit with the `bashOutputMaxChars` key, which any settings file accepts.